Sam, a support operations manager, wants to know where in Slack his staff's Claude usage starts, but the location column in his export is blank. The export calls the legacy Claude Enterprise report `GET /v1/organizations/analytics/user_usage_report` with a `read:analytics` key. Its `slack_channel_id` field names the Slack channel the usage originated from, and it is populated only when the request includes `group_by[]=slack_channel_id`.

Blanks will remain after grouping. The field is null for usage outside Slack, for some usage of Claude Tag (Claude in Slack) that has no channel recorded, and for usage recorded before channel attribution was enabled. Sam should also know that this report covers only usage attributed to a user account, which leaves out Claude Tag usage in Slack channels; the bucketed `GET /v1/organizations/analytics/usage_report` accepts the same `group_by[]` values. New integrations use `GET /v1/organizations/analytics/usage`.